**Q: I ran the command from a Zoom Rivet sample's README. The port it implies must be the one the module receiver uses, correct?**

Not necessarily. The Rivet SDK skill in the partner-built Zoom plugin for Claude (GitHub repository anthropics/knowledge-work-plugins) warns about exactly this mismatch in its drift notes. Some README commands in the Zoom Rivet samples imply one port, yet the module receivers may actually be on `base+1`, one above the base port, or on separate per-module ports. This fits another pattern the skill confirmed: multi-module samples give every module a unique port. Check which port the module's receiver really uses instead of taking it from the README command.